**Cloudinary Asset Management MCP Server: just upload and search? No transforms or backups?**

That's mistaken. Beyond its upload and search tools, the Cloudinary Asset Management MCP Server in the Claude marketplace also includes `transform-asset`, `get-tx-reference`, `generate-archive`, `download-asset-backup` and `get-usage-details`. Transformation is named in the listing's description too, which reads: "Upload, organize, search, and transform images, videos, and files with AI-powered tools." Going by the tool names, `transform-asset` covers transformations, `generate-archive` covers archives, `download-asset-backup` covers backups and `get-usage-details` covers usage details. All five count toward the 23 tools that the listing names.